Your newest stored activity for a control is the point from which you read the Compliance API's Activity Feed again when the Security posture endpoint reports an attestation that your store cannot match. With no activity stored for that control, read from `attested_at`, inclusive. In both situations the 15 days you allow before storing and flagging a placeholder for the missing activity are counted from `attested_at` (a first run for the organization stores it immediately, unreviewed). The daily check's decision table lists this mismatch as row 10.